Telling whether a reply came through a tool or straight from the model is one of the goals of the chatbot setup lesson in Claude Academy's course "Building with the Claude API". A question about the documents, such as "what do the documents say?", offers a clear case right after setup. The tools for reading and updating documents have not been written at that point, which leaves the model alone as the origin of the answer. That is the state of the unmodified Model Context Protocol (MCP) chatbot starter project.